A backend engineer named Tomás is upgrading an older integration that watches a shared document. His code has two moving parts: one call that registers interest in a particular resource, and an HTTP GET connection. He is moving to the 2026-07-28 version of the Model Context Protocol (MCP) and wonders what those two pieces map to.

Both map to one request. In MCP specification version 2026-07-28, `subscriptions/listen` replaces the former `resources/subscribe` RPC and also replaces the HTTP GET endpoint. It opens a long-lived stream of notifications from server to client.

Tomás removes the `resources/subscribe` call and the GET connection. In their place he sends `subscriptions/listen` and lists the resource's URI in the `resourceSubscriptions` array of the request's `notifications` filter. Changes to that resource then arrive on the stream as `notifications/resources/updated`.